# Worked example: reading one row of a Claude spend report

An Owner on a Claude Enterprise plan exports the spend report CSV from Analytics for Last Month and looks at one row. The numbers are illustrative.

| Field | Value |
|---|---|
| Product | Office Agents |
| `total_requests` | 400 |
| `total_prompt_tokens` | 2,000,000 |
| `total_completion_tokens` | 150,000 |
| `total_gross_spend_usd` | 20.00 |
| `total_net_spend_usd` | 16.00 |

**Scope.** The row describes one person's usage of one model, summed across the full month. It also carries the user's email, account UUID, model and model family. Office Agents is an aggregate of the Claude add-ins for Excel, PowerPoint and Word.

**Requests.** The 400 is a count of individual API calls to Claude. One request is counted each time an app or user sends a message and gets a response.

**Tokens.** The 2,000,000 prompt tokens are the input side of those requests, which means more than what the person typed: system prompts, conversation history and tool definitions count alongside user messages. The 150,000 completion tokens are what Claude generated, extended thinking tokens included.

**Money.** Gross spend, $20.00, is the USD cost before any discounts or credits. Net spend, $16.00, is the cost once discounts, credits or negotiated rates are applied, and it is what the organization actually spent.

**Neighboring items.** If the same export shows Code Review or security features listed on their own, that is expected. Some activity that used to be grouped under Claude Code, including those, now appears as separate line items.